**Q: If I save a group configuration for Claude Code, does it hit that group right away? I'd like to test first.**

Saving one doesn't change what members get. They keep receiving the organization-wide configuration until you click **Switch to group-based configurations** in the banner at the top of the **Organization settings > Claude Code > Managed settings** page on claude.ai and confirm. You can add configurations, set the catch-all for unmatched members, rank the groups and check the results beforehand.

After the switch, members receive their configurations within about an hour, apart from keys that apply only at the next launch. Group configurations need an Enterprise plan and aren't available yet with HIPAA enabled.